Before a script in a Claude Enterprise organization writes a Plugin's installation setting, it needs the right credential: an Admin API key that carries the `write:plugins` scope. That key and scope are what the Claude Plugins API accepts for the request `POST /v1/organizations/plugins/{plugin_id}/installation_settings/{target}`, the operation named Set Plugin Installation Setting. The operation covers organization-owned Plugins and writes the setting for the whole organization or one RBAC Group.